Summarizing a long tool-runner conversation no longer costs an extra client round-trip in v1 of the Anthropic Python SDK, because the API now does that work itself. This server-side compaction is a beta enabled with `betas=["compact-2026-01-12"]`, and its trigger cannot be lower than 50,000 tokens. Code migrating from `0.x` must drop the removed `compaction_control` argument of `tool_runner()` and add a `compact_20260112` edit under `context_management`.

```python
# Before (0.x)
compaction_control={"enabled": True, "context_token_threshold": 100_000}

# After (v1)
betas=["compact-2026-01-12"],
context_management={
    "edits": [
        {"type": "compact_20260112", "trigger": {"type": "input_tokens", "value": 100_000}}
    ]
},
```